A language school is deciding between the Anthropic managed and Google managed versions of Claude Models on Google Cloud. Its essay-feedback service gives Claude Haiku 4.5 a fixed number of tokens to reason about grammar before commenting, and the developer has added a comparison row titled "keeps our reasoning allowance?"

That row reads the same in both columns. The allowance is extended thinking, a legacy Messages API feature switched on with `thinking` set to type `"enabled"` and a `budget_tokens` value. Under either management option it is available for Claude Opus 4.5 and Claude Haiku 4.5, and deprecated for Claude Opus 4.6 and Claude Sonnet 4.6.

The school can therefore choose between the two on other grounds. The model choice matters more: Claude 4.7 and later models refuse `budget_tokens` requests with a 400 error, and adaptive thinking is the recommended alternative on any model that accepts it.